**`compaction` entries and the input-token trigger**

Each `compaction` entry in `usage.iterations` of the Claude beta Messages API closes a context that had reached at least the trigger threshold, provided an input-token trigger is in effect. That trigger is the default, and its threshold is 150,000 tokens unless configured otherwise. The closed context can be larger than the threshold, exceeding it by the final iteration's output and tool results. Compaction here means the server-side request that summarizes the context being closed.